Helen, a chief of staff at a design studio, is skeptical. Her company already has a dedicated system for evaluating staff, so why would anyone want that material inside an AI assistant as well?

The Lattice plugin's listing on the Claude marketplace opens with its answer to that question. "Performance management doesn't happen just in performance management software," it says. It then names where the activity does take place: in meetings, feedback, goals, updates, "and increasingly in the AI tool you open before your email." The argument is about where the work occurs. If people start their day in an AI tool, the listing reasons, performance context belongs there too. That is the stated rationale for Lattice MCP, which connects this context into Claude so that employees can submit updates and managers can draft reviews without leaving the conversation.